Picture an async tool loop on the Claude Messages API that has just collected a late result from a background test run when its quick `list_packages` tool raises an exception. If the exception ends the loop, Claude's response and that late result are both lost. The test call remains `running`, and resending the conversation can then return the `unexpected tool_use_id` error. A slow tool that can't start creates the same risk. In either case the loop should keep going and answer the affected call with a `tool_result` that has `"status": "failed"`.